**Q: I've been assuming `onLiveTranscriptionMsgInfoReceived` in the Zoom Windows Meeting SDK gives me the untranslated text. Is that the right hook?**

It isn't; that callback is for the translated text. According to the Windows captions guide in the Zoom plugin, a partner-built Claude plugin in Anthropic's knowledge-work-plugins repository, `onLiveTranscriptionMsgInfoReceived` is called when a translated transcription message is received. The original, untranslated message arrives through `onOriginalLanguageMsgReceived`. Both are callbacks of `IClosedCaptionControllerEvent`, the SDK's caption event interface, and both take the same argument, a pointer to `ILiveTranscriptionMessageInfo`:

```cpp
virtual void onOriginalLanguageMsgReceived(
    ZOOMSDK::ILiveTranscriptionMessageInfo* messageInfo
) override;

virtual void onLiveTranscriptionMsgInfoReceived(
    ZOOMSDK::ILiveTranscriptionMessageInfo* messageInfo
) override;
```

Since the parameter lists are identical, the callback name is what separates the original-language message from the translated one.